Priya has just started as a support agent at an online tea shop. A customer writes in the chat to ask whether yesterday's order has shipped. The shop has added the WooCommerce Customer Support by Chatway plugin to Claude, and Priya assumes she can ask Claude to look up the order in the store.

That lookup falls outside what the plugin does. Its listing in the Claude marketplace states the limit in one sentence: "Works with Chatway conversations without direct access to live orders." The plugin operates on the customer conversations held in Chatway and does not read the store's live order records.

Priya therefore has to check the current status of the order herself, outside the plugin. She can still use the plugin for the conversation side, since the listing says it drafts personalized replies to order, shipping and refund questions.